**Timeline of an early termination under the clinical-trial-protocol skill**

The clinical-trial-protocol skill in Anthropic's anthropics/healthcare repository sets out, for protocol Section 10.2, what happens when a clinical study stops before its planned end.

**The trigger.** Six circumstances are named. The safety profile may be unacceptable because the rate or severity of serious adverse events (SAEs) exceeds acceptable risk. An interim analysis may show futility, meaning a low probability of achieving the study objectives. New data from other studies may render the study obsolete or unethical. FDA or another regulatory authority may request termination. The sponsor may decide for business, financial or strategic reasons. Enrollment may be inadequate within a reasonable timeframe.

**Notification.** The institutional review board (IRB) is told immediately, with the reason. For drug (IND) or device (IDE) studies, FDA is notified within the timeframe that regulations require. All enrolled participants receive a letter explaining the termination, all investigator sites are notified, and the ClinicalTrials.gov status becomes "Terminated" with the reason.

**Safety follow-up.** Enrolled participants continue follow-up per protocol or on an abbreviated schedule. Adverse events are followed to resolution or stabilization, and participants are encouraged to complete a final safety visit.

**Data.** Everything up to the termination point is collected, entry is completed for available data, and the final database lock takes place.

**Analysis and reporting.** All available data are analyzed, and a final study report is submitted to FDA and the IRB. Results are posted on ClinicalTrials.gov per 42 CFR Part 11 if applicable.